The lbo-model skill, from the model-builder plugin in Anthropic's financial-services GitHub repository, sets five checks for debt or financing schedules where an LBO (Leveraged Buyout) model has them. Beginning balances tie to sources or to the prior period. Interest is calculated on the appropriate balance, typically the beginning balance. Paydowns respect cash availability and priority. Ending balances cannot be negative. Totals sum the debt tranches correctly.